**The Standard home in Claude Desktop (Claude for Government)**

The Standard home affects what happens when a user sends a message from the home screen of Claude Desktop on Claude for Government. With it, that message starts a Cowork session. Cowork is the application's way of working on longer tasks with a local workspace folder. One condition applies: the device has to be able to run Cowork.